The `thinking:` argument of `client.messages.create` in the Anthropic Ruby SDK takes a different hash depending on the Claude model. Fable / Mythos 5, 5.1 and 5.2, Opus 4.6 and later, and Sonnet 4.6 and later use adaptive thinking:

```ruby
thinking: { type: "adaptive" }
```

Models older than those use the enabled type with a token budget, which must be 1024 or more and smaller than `max_tokens`. With `max_tokens: 16000`, this value satisfies both limits:

```ruby
thinking: { type: "enabled", budget_tokens: 8000 }
```